**Only a few of us should touch attestations. How do we catch anyone else?**

*We have a short list of people who manage Security posture attestations, and I'd like to know if somebody off that list edits one.*

Store those people's `user_id` values in your SIEM as a list, here named `allowed_user_ids`, and run this pseudocode rule over your stored Compliance API Activity Feed activities:

```sql
type == "org_security_control_attestation_updated"
AND actor.type != "system_actor"
AND NOT (actor.type == "user_actor" AND actor.user_id IN allowed_user_ids)
```

It alerts when an attestation is recorded, changed, saved again, or cleared by someone off the list. Just two kinds of actor pass quietly: a `user_actor` on your list and a `system_actor`. Every other actor fires the rule.